Google does not regard the secret of a Desktop-app OAuth client as confidential. For that reason an administrator of Claude Desktop on 3P can deliver it from the Admin Console. The secret pairs with the client ID stored in `inferenceVertexOAuthClientId`, and its own place in the Vertex settings is the string key `inferenceVertexOAuthClientSecret` ("Google OAuth client secret"), supported from version 1.2581.0 onward.